The stop rule ends the model × effort cost walk, an eval-driven search across Claude model tiers and effort levels. It has two conditions. First, no unprobed cell may project under c*, the cost of the incumbent, which is the passing cell currently holding the lead. Second, the extension trigger, which sends the walk up to probe the low-effort cell of the frontier tier above the grid, must be quiet. With both conditions met, the incumbent is the answer.